You can tell where a saved Safety Case record came from by its keys. If it carries `schema_version`, `derived_data_object_keys` or `transcripts[].object_key`, it's a Safety Case file from a bucket in your own cloud account. If it carries `type` and `organization_id`, it came from the Safety Cases API, the beta feature in Anthropic's Compliance API. A transcript entry with the user profile key left out also fits the file format. The API instead returns `transcripts[].user_profile_id` as `null` when no ID exists or the message's age exceeds 28 days.